A second-year analyst on a sell-side team has been asked to find out which buyers might want a client's business, but nobody outside the deal can learn yet that this particular company is for sale. She needs something to send before anyone has signed a confidentiality agreement.

The teaser skill in the Investment Banking plugin, published in Anthropic's GitHub repository anthropics/financial-services, is built for this stage. It drafts anonymous one-page company teasers for sell-side M&A processes, meaning deals where the team represents the seller. The result is a compelling summary of the business that leaves out the company's identity. Its purpose is to gauge buyer interest before the NDA (non-disclosure agreement) is executed. The plugin also lists a matching command, `/teaser [company]`, which produces an anonymous one-page company teaser.